The output preferences docx, md, notion and canva each change the form of the 30-day brief from the content-strategy skill in Anthropic's Small Business plugin, while the content stays the same. A docx or md preference yields a DOCX or markdown file. A notion preference yields a Notion page created through the connector, at a named destination and never overwriting. A canva preference yields a Canva Doc made through the Canva connector: a new design each run, named with the date, with tables turned into lists.